**Code review: collecting file IDs from bash results in the Claude Messages API**

This Python helper works on content blocks for the Claude Messages API (`POST /v1/messages`), held as dictionaries. It is meant to gather the file IDs from a bash result.

```python
def output_files(block):
    items = block["content"]["content"]
    return [i["file_id"] for i in items
            if i["type"] == "code_execution_output"]
```

**Comment 1: wrong item type.** `code_execution_output` is the item type inside a `code_execution_result`. That object and `bash_code_execution_result` look alike: both have `stdout`, `stderr`, a numeric `return_code` and a `content` array whose items carry a `file_id`. The bash items, however, are typed `bash_code_execution_output`, so this filter drops all of them.

**Comment 2: the error branch is missing.** A `bash_code_execution_tool_result` block has a `tool_use_id`, an optional `cache_control`, and a `content` that can also be a `bash_code_execution_tool_result_error`. That object has no inner array. Its `error_code` is `invalid_tool_input`, `unavailable`, `too_many_requests`, `execution_time_exceeded` or `output_file_too_large`.

```python
def output_files(block):
    result = block["content"]
    if result["type"] == "bash_code_execution_tool_result_error":
        raise RuntimeError(result["error_code"])
    return [i["file_id"] for i in result["content"]
            if i["type"] == "bash_code_execution_output"]
```

**Comment 3: direction of travel.** A `file_id` also appears on the `container_upload` content block, which should stay out of this helper. That block has `type: "container_upload"`, a `file_id` and an optional `cache_control`, and it represents a file to be uploaded to the container. Files uploaded that way are available in the container's input directory, so they are inputs and not results.